**Streamable HTTP**

Streamable HTTP is the transport that the Model Context Protocol (MCP) specification defines for remote servers, and it is the one a remote MCP server built for Claude should use. A transport is the way Claude and the server exchange MCP messages. Claude also supports the legacy HTTP+SSE transport, but HTTP+SSE is being deprecated in favor of Streamable HTTP.